# How to extract a typed record with Claude in TypeScript and C#

JSON outputs, one of the two structured outputs features of the Claude API, make Claude's response follow a schema sent in `output_config.format`. The TypeScript and C# SDKs build that schema and parse the reply for you. Both examples below pull order details from a message with `claude-opus-5-6`, and `client` is the SDK client (`new Anthropic()` in TypeScript, `new AnthropicClient()` in C#).

## TypeScript

1. Describe the fields as a Zod schema.
2. Import `zodOutputFormat` from `@anthropic-ai/sdk/helpers/zod` and wrap the schema in it.
3. Call `client.messages.parse()` and read `parsed_output`.

```typescript
import { z } from "zod";
import { zodOutputFormat } from "@anthropic-ai/sdk/helpers/zod";

const OrderSchema = z.object({ product: z.string(), rush: z.boolean() });

const response = await client.messages.parse({
  model: "claude-opus-5-6",
  max_tokens: 1024,
  messages: [{ role: "user", content: "Extract the order: one desk lamp, rush delivery." }],
  output_config: { format: zodOutputFormat(OrderSchema) }
});
console.log(response.parsed_output);
```

The work is split between two functions. Transforming the schema is the job of `zodOutputFormat()`. Validating the response is the job of `parse()`, which returns a value whose type matches the Zod schema.

## C#

1. Declare a plain class or record.
2. Supply it as the type argument of the generic `Create<T>()` overload.
3. Collect the object from the content blocks with `Parsed()`.

```csharp
var response = await client.Messages.Create<Order>(new MessageCreateParams
{
    Model = Model.ClaudeOpus5_6,
    MaxTokens = 1024,
    Messages = [new UserMessageParam { Content = "Extract the order: one desk lamp, rush delivery." }],
});

var order = response.Content.Select(block => block.Parsed()).OfType<Order>().FirstOrDefault();

public record Order
{
    public string Product { get; set; } = "";
    public bool Rush { get; set; }
}
```

From `Order`, the C# SDK derives a JSON schema and transforms it. Each text block in the response is then parsed back into `Order`, which is why the code reads the result block by block.